**My self-hosted agent has no web access, yet nothing errored**

*I created an agent with the default toolset on our self-hosted Claude Managed Agents server. I figured the server would complain if any tool were missing, but it ran happily and never touched the web.*

Web tools are off after installation, and this particular case is silent. Until you set up web tools on a self-hosted Claude Managed Agents server, an agent with the default toolset runs without them and you get no error.

Naming a tool explicitly is handled differently: you can't save an agent that names a web tool and leaves that tool on. Set up web tools on the server before creating agents that need them, and check your inference provider, because web tools depend on it too.